# How to confirm a Claude Code managed settings rollout on one machine

Managed settings are the settings an organization deploys to every developer's machine, and Claude Code applies them above user, project and local values, apart from a few security-sensitive exceptions. Test one machine before pushing a policy to the fleet. The same check works when a developer reports that a policy isn't applying.

**1. Open the Claude Code CLI in a terminal.** The Code tab in Claude Desktop won't do, because `/status` there opens a card that lacks the line you need.

**2. Run `/status` and read `Setting sources`.** A managed source in effect appears as `Enterprise managed settings` with the selected source in parentheses:

```text
Setting sources: Enterprise managed settings (file)
```

| Label | Selected source |
| :- | :- |
| `(remote)` | Server-managed settings from claude.ai or a gateway |
| `(plist)` or `(HKLM)` | An MDM or OS policy |
| `(file)`, `(drop-ins)`, `(file + drop-ins)` | `managed-settings.json`, the drop-in directory, or both |
| `(HKCU)` | The user-writable registry fallback |
| `(parent process)` | An embedding host, meaning an application that launched Claude Code |
| `(helper)` | A `policyHelper` executable configured by the selected MDM or file source |

**3. Run `claude doctor`.** Where `/status` tells you which source Claude Code selected, `claude doctor` lists what it dropped.

**4. Chase a missing source.** On v2.1.242 or later, if your source appears on no `/status` line, check the source itself. A managed settings file or MDM policy has to sit at the location for the operating system and contain a policy key. For server-managed settings, `claude doctor` run in a shell on the developer's machine shows the fetch outcome on v2.1.248 or later.